**`reason: "superseded"` on a revoked OAuth connection**

`superseded` is one value of the `reason` field on the `platform_oauth_connection_revoked` activity in the Claude API compliance feed (`GET /v1/compliance/activities`). An OAuth connection is the consent given to an OAuth app. This value says the connection ended because a member gave a newer approval to the same app. The `actor` on such a record is the member whose newer approval ended the connection.